**Q: I run our Claude Code plugin marketplace. Some entries link out to other people's repos and some sit in subfolders of ours. Who is supposed to create release tags, and in which repo?**

Look at each entry's plugin source in `marketplace.json`. Tags belong on the repository that the source points at, because that's where version constraints from dependent plugins resolve.

- For a `github`, `url`, or `git-subdir` source, that's the plugin's own repository, and tagging falls to the plugin's author.
- For a relative path such as `./plugins/secrets-vault`, that's the marketplace repository, and tagging falls to you as the marketplace maintainer.

So you tag the plugins kept in your subfolders, and you ask the outside authors to tag theirs if anyone depends on them with a version constraint.